After each outage, a site reliability engineer feeds logs from dozens of services through one frontier model, and the reading dominates the bill. He has seen a cheaper team design for web research and assumes that it applies only to the web. The orchestrator pattern in Claude Managed Agents (beta API) is broader. A frontier orchestrator plans and synthesizes, while cheap workers read in parallel context windows and report distilled findings. Log triage and document review have the same read-heavy, coverage-shaped profile as web research, so the same split suits them. He could send one brief per service and compare real bills against a solo agent held to the same standard. The split does not pay on narrow questions or where the raw material needs frontier judgment, and each worker thread adds fixed setup overhead.